If people add your connector and see no offer to sign up with Claude, even though your test server check passed, the feature may not be switched on for your listing yet. In this Claude Platform beta, activation follows a test with the listing itself and a request from you to Anthropic. Until both are done, Claude doesn't display the dialog box that offers **Continue with Claude** for that listing.